`anthropic.MessageNewParams` holds the contents of a basic Claude API request in Go: `Model`, `MaxTokens` and `Messages`. It is the second argument to `client.Messages.New`, after a context. The call returns a response and an error, and the error is checked straight away.

```go
response, err := client.Messages.New(context.Background(), anthropic.MessageNewParams{
    Model:     "claude-opus-5-6",
    MaxTokens: 16000,
    Messages: []anthropic.MessageParam{
        anthropic.NewUserMessage(anthropic.NewTextBlock("What is the capital of France?")),
    },
})
if err != nil {
    log.Fatal(err)
}
```

This example for Anthropic's Go SDK targets Claude Opus 5.6.